**INC-2020 in the On-Call Kit: a walkthrough of a fictional incident thread**

Anthropic's GitHub repository anthropics/oncall-kit contains the file `test-fixtures/corpus/threads/INC-2020.md`. Its title line reads "INC-2020 — 2026-06-21 (FICTIONAL — test fixture)". The outage never happened, and the engineer in it, Dan Kovac, is a made-up character. The file is a sample of what an incident thread looks like from first alert to resolution.

The invented sequence runs as follows:

1. **Alert.** At 16:52 on 2026-06-21, an account named `alerts-bot` posts that the alert `mq-depth` is firing and points readers to the #ci-alerts channel.
2. **Acknowledgement.** Dan Kovac replies "on it."
3. **Metrics and logs.** He names the `mq.depth` panel and the coordinator logs, along with this search:

```
grep 'lease\|lock' coordinator.log
```

4. **Recent deploys.** Using the releases feed, he checks whether a deploy touched the coordinator in the window.
5. **Root cause.** He writes "root cause: depth: serialized giant PR again."
6. **Fix.** His next message is "fix: split batches."
7. **Resolution.** In a message stamped +20m, he reports "metrics back to baseline. resolving."

Only two accounts post in the thread, the alert bot and the engineer. Like the repository's README, the file carries a 2026 Anthropic PBC copyright notice and the license identifier Apache-2.0. The On-Call Kit itself is described in its README as a reference implementation that is not maintained and not accepting contributions.